**Growing global instructions over time in Claude Cowork**

Global instructions in Claude Cowork, the standing brief applied to every session, don't need to be complete on day one. A first version can be just a few sentences. As the user works with Cowork more, certain corrections tend to come up again and again, for example "share the bottom line up front in your responses" or "don't use Oxford commas". Each repeated correction of that kind is a good candidate to add to the brief.